**`user_profile_already_linked`**

`user_profile_already_linked` is a Linked billing error. Linked billing, in beta on the Claude API, bills requests to a customer's Claude organization by connecting it to a user profile, the developer's record for that customer. The error occurs when a customer who is approving the app selects an organization that is already linked to another of the developer's user profiles. In that case the approval is refused.